# Worked example: three corrections during a refactor in Claude Code

Dana is refactoring on her own branch with Claude Code. Claude takes guidance from CLAUDE.md files, and three situations require her to decide what to write and where.

**Architectural decisions for the branch.** Dana wants Claude to keep several design choices in mind while she works. The project CLAUDE.md is checked into the repo and shared with her team, so notes placed there would affect everyone. The user CLAUDE.md carries personal preferences to every project on her machine, which is too wide a scope. She picks the local CLAUDE.md, which git ignores and which holds her personal notes for this repository only.

**A misplaced route.** Claude creates an API route in the wrong folder. The project file says "Follow best practices for API routes," a rule that neither Dana nor Claude can check. She reads the error as a bug report against the file instead of just moving the route by hand, and she replaces the vague line with a checkable one:

```
Put new API routes in src/api/handlers, one per file.
```

**An export style.** Claude writes a default export, which her team avoids. "Don't use default exports" would ban the behavior without saying what to do instead, so Dana states the replacement and lets Claude record it:

```
Use named exports, not default exports. Add that to the CLAUDE.md file.
```

Claude writes the rule for her. The route and export rules are team conventions, so they belong in the shared project file, while the branch notes stay local.